`/macro-rates` is a command in the LSEG Financial Analytics Plugin, a partner-built plugin kept in Anthropic's GitHub repository anthropics/financial-services. It builds a macro and rates dashboard that covers key economic indicators, the yield curve with slope analysis, a decomposition of real rates, and swap spread context. To do so, it draws on LSEG tools for macroeconomic data, yield curves, inflation curves, swap pricing and historical data. The command file is `plugins/partner-built/lseg/commands/macro-rates.md`.